Anthropic's Frontier Deployed Engineer Residency, part of Claude Frontier Academy, runs in three stages. It opens with the intensive, which lasts 4 days. The residency follows and lasts 12 weeks. The last stage is the credential, an assessment in which residents complete a final practical to earn the Claude Frontier Deployed Engineer badge.